A sales director wants her reps' Claude plugin to refer to the system where the company keeps its customer records, and she asks how that system can be identified during customization. The answer is in the CRM (customer relationship management) entry of search-strategies.md. This reference file belongs to the cowork-plugin-customizer skill in Anthropic's knowledge-work-plugins repository and supplies query patterns for gathering organizational context. For CRM it suggests this search:

```
"Salesforce" OR "HubSpot"
```

Two products are named, and a mention of either one matches. The reference pairs the query with two things to look for: deal mentions and customer record links. If one of her reps has discussed a deal and included a link to the customer's record, that message contains both clues and can show which CRM the company uses.